**Limits of `x-claude-code-prev-tool-durations`**

`x-claude-code-prev-tool-durations`, the Claude Code gateway hint header (v2.1.273 or later) that reports tool call run times, leaves out several things. Compaction calls, side requests, and the first request of a new prompt never carry it, so its absence doesn't show that a turn ran no tools. Each reported time excludes permission prompts and hooks. Tool calls running in parallel each report their own duration. As a result, summing the entries won't give the gap between two requests.